Without write access in a session, a skill has nowhere to save a record such as a downtime record or register row, so the usual short table of decision fields is not enough. The whole record is printed instead, in table form rather than a code block. It carries the label "not stored — paste this back next time". This fallback is the third step for records in `shared/replies.md` of the Claude for Manufacturing plugin.